**Unsure whether a tunnel key actually leaked?**

Uncertainty is no reason to wait. Suppose you can't rule out that someone saw the server certificate's private key for a Claude Enterprise MCP tunnel, or the key of your certificate authority (CA). The same goes for the places that can store such a key, namely the `data/` directory and the `mcp-tunnel` Secret, and for a setup token exposed along with a connect token. Each of these possible exposures calls for the compromise response, the procedure that shuts down and replaces the tunnel.